**Why does the Claude compaction tutorial start with a run that doesn't compact anything? I thought that was the whole point.**

That first run is the baseline. The Claude Cookbook tutorial "Automatic context compaction", published November 24, 2025, teaches the `compaction_control` parameter, which replaces a long conversation history with a summary once token usage passes a threshold. Before using it, the tutorial runs the job with that parameter unset so you can watch the context grow.

The job is an AI customer service agent on `claude-sonnet-4-6` that processes a queue of 5 support tickets through the beta tool runner in the Anthropic Python SDK (`client.beta.messages.tool_runner`). Results from each classification, knowledge base search and drafted reply stay in the history, and the run prints token counts for every turn.